**Reading a log: 5-minute writes in an application that asked for 1 hour**

An analyst's research tool calls Claude with web search, a server tool, and users often pause for twenty minutes between questions. Prompt cache entries live for 5 minutes by default, and a call made outside the lifetime misses. The developers therefore switched to the 1-hour duration, which costs extra and is offered on every platform that supports prompt caching:

```json
"cache_control": {
  "type": "ephemeral",
  "ttl": "1h"
}
```

One logged response then showed this:

```json
{
  "usage": {
    "input_tokens": 2048,
    "cache_read_input_tokens": 1800,
    "cache_creation_input_tokens": 248,
    "output_tokens": 503,
    "cache_creation": {
      "ephemeral_5m_input_tokens": 148,
      "ephemeral_1h_input_tokens": 100
    }
  }
}
```

**What is `cache_creation`?** It breaks the tokens written to the cache into the two durations. Its values add up to `cache_creation_input_tokens`: 148 five-minute tokens and 100 one-hour tokens make 248.

**Why are there 5-minute writes at all?** Results from server tools such as web search are cached automatically. An application using those tools can therefore see `ephemeral_5m_input_tokens` that it never requested, and such a figure does not by itself show that `ttl` was set wrongly.

**What if caching still behaves unexpectedly?** Two basic checks come first. Compare the gap between calls with the lifetime of the entry, whether 5 minutes or 1 hour. Then confirm that the cached content reaches the minimum number of tokens, a threshold that depends on the model and the platform.